A podcast network wants show notes for the week's episodes ready for its Friday 9 a.m. newsletter. The developer has moved the job to cheaper background processing with Claude and now has to choose when the scheduler should start it. Test runs came back quickly, so 8 a.m. on Friday looks tempting.

That start time is too tight. The Message Batches API on Claude Platform processes Messages API requests asynchronously: most batches complete within 1 hour, and the maximum is 24 hours. The one-hour figure describes the typical case, while the 24-hour figure is the one to plan a deadline around.

Submitting the batch by Thursday morning leaves room for the full window. The job can check `client.messages.batches.retrieve(messageBatch.id)` in the TypeScript SDK and pick up the notes as soon as `processing_status` reads `"ended"`.